**Q: How do I install Anthropic's Claude Code plugin for building commerce agents? I already have the repo cloned, if that matters.**

The plugin is called commerce-builder, and installing it takes two commands. The first adds the anthropics/commerce-agents repository as a plugin marketplace, and the second installs the plugin from it:

```bash
claude plugin marketplace add anthropics/commerce-agents
claude plugin install commerce-builder@claude-commerce-agents
```

Since you have a clone, you can give the path of that local clone to the first command in place of `anthropics/commerce-agents`. The second command stays as shown. Note that the name after the `@` is `claude-commerce-agents`, which differs from the repository name.